**Q: Does Claude Code Action have a ready-made workflow for reviewing newcomers' pull requests more strictly?**

Yes. The solutions guide, `docs/solutions.md` in the `anthropics/claude-code-action` repository, has one under "Review PRs from External Contributors", meant for applying stricter review criteria to external or new contributors. It fires on `pull_request` events of type `opened` and `synchronize` (new commits). An `if:` condition on the job then limits it to authors whose association is `FIRST_TIME_CONTRIBUTOR`:

```yaml
on:
  pull_request:
    types: [opened, synchronize]

jobs:
  external-review:
    if: github.event.pull_request.author_association == 'FIRST_TIME_CONTRIBUTOR'
```

One limit matters before you copy it: as written, the workflow doesn't run Claude on pull requests from forks.